Keeping Claude's personality and conventions the same from one Claude Code session to the next is a separate goal from recalling past work. A user can address it by defining an identity file that persists between sessions. The option to define such a file is a feature of Remember, the Claude marketplace plugin that also provides continuous memory through daily logs.